Over several releases, a screenplay-feedback service has accumulated features on different Claude Opus versions. The lead developer wants to choose where each model call runs without first upgrading everything to one version.

Data residency covers this through `inference_geo`, which sets model inference to `"us"` or `"global"`. Six Opus models support it: Claude Opus 5.6, Opus 5.5, Opus 5, Opus 4.8, Opus 4.7 and Opus 4.6.

| API | Platforms for these six models |
| --- | --- |
| Messages API | Claude API, Claude Platform on AWS, Claude Models on Google Cloud (Anthropic managed) |
| Managed Agents | Claude API, Claude Platform on AWS |

Features built on Messages API calls can use the control on any of the three platforms, while agent features need one of the first two. A feature still on an Opus model older than Claude Opus 4.6 has to move, since older models return a 400 error when a request includes `inference_geo`.